Client construction is one of the lines to change when an application migrates from Amazon Bedrock to Claude Platform on AWS. A `bedrock-runtime` application has been using `AnthropicBedrock` or the Bedrock or AWS SDK, and a `bedrock-mantle` application has been using `AnthropicBedrockMantle`. Each switches to a client built specifically for Claude Platform on AWS, which is in beta. With the Python SDK, the new lines are these:

```python
from anthropic import AnthropicAWS

client = AnthropicAWS()
```

The Python client's name is `AnthropicAWS`.